Content block order is a small lever in Claude vision prompts, which combine `image` blocks and `text` blocks in one user message. Vision-capable Claude models such as `claude-opus-5-6` work best when the image block leads and the text question follows, so that arrangement is preferred wherever the use case allows it. The preference is not a requirement: an image placed after text, or between pieces of text, still performs well.